**Q: Can I lay out the comps table however I like when using the initiating-coverage skill, or is there a set structure?**

There is a set structure. The Task 3 valuation workflow of the initiating-coverage skill, in Anthropic's financial-services repository, labels its comparable companies table a mandatory format. The columns are company, ticker, market cap ($B), EV/Revenue LTM and NTM, EV/EBITDA LTM and NTM, P/E NTM, revenue growth and EBITDA margin, where EV is enterprise value. Each peer gets one row, and the target company has a separate row. A note below gives the market data date, the definitions and the sources:

```
Note: Market data as of [Date]. LTM = Last Twelve Months. NTM = Next Twelve Months.
Source: FactSet, company filings, [Analyst] estimates.
```